`errored()`, `canceled()` and `expired()` on `response.result()` are the Anthropic Java SDK's three accessors for a Claude Message Batches API request that did not succeed, where `response` is a `MessageBatchIndividualResponse`. Each is checked with `ifPresent`. An errored result carries its details at `failed.error().error()`. An expired result means the request should be resubmitted.

```java
String id = response.customId();
response.result().errored().ifPresent(failed ->
    System.out.println(id + ": " + failed.error().error()));
response.result().canceled().ifPresent(canceled -> System.out.println(id + ": canceled"));
response.result().expired().ifPresent(expired -> System.out.println(id + ": expired - resubmit"));
```